**Which error is worse: a discarded finding or a hidden bug?**

An automated reviewer can err by raising something that later gets thrown out, or by staying quiet about a genuine defect. A team that considers the silence worse can say so to the model outright. That is the approach of the recommended prompt language for code review on Claude Sonnet 5, which names coverage as the goal and then states the preference in these words:

```text
it is better to surface a finding that later gets filtered out than to silently drop a real bug
```